The owner of a small subscription box shop comes back from a week away to a full Gmail inbox. He has the Gmail integration turned on in Claude and is about to type "find important emails."

That request gives Claude little to filter on. When Claude searches an inbox, specific requests work better than vague ones. A stronger version for him is "customer emails mentioning billing issues in the last week," which names the sender type, the topic and the time range. A conference organizer would do the same with "emails from speakers about their session needs."

Claude understands context and can find related messages without exact keyword matches, but it relies on direction from the user. The more context the shop owner provides about what matters to him, the better Claude can filter what is relevant.